**Telling which personal Outlook items are marked as Claude's**

Mail that Claude drafts, forwards or sends from a personal Microsoft account (Free, Pro, Max and Ultra plans) is marked, but the marking has gaps. A calendar invitation carries no tag, and neither does a draft that Claude did not create. For the rest, Claude's Microsoft 365 connector includes a header that identifies the email as agent-initiated.